# Troubleshooting: `undefined` or `unknown field` on beta union names in the Claude API Go SDK v2

**Symptom.** After a move to Go SDK v2 (Claude API version `2026-10-21`), the compiler reports a beta union field or constructor as `undefined` or as an `unknown field`.

**Cause 1: the spelling belongs to a different v2 release.** The latest Go SDK removes a stray `s` from six beta union field names, while older v2 releases keep it. Try the other spelling.

| Older v2 | Latest version |
| --- | --- |
| `OfBetaManagedAgentsAgents` | `OfBetaManagedAgentsAgent` |
| `OfBetaManagedAgentsAdvisors` | `OfBetaManagedAgentsAdvisor` |
| `OfBetaManagedAgentsMultiagentSelfs` | `OfBetaManagedAgentsMultiagentSelf` |
| `OfBetaManagedAgentsAgentWithOverridess` | `OfBetaManagedAgentsAgentWithOverrides` |
| `OfBetaManagedAgentsModelConfigsEffortBetaManagedAgentsEffortLevel` | `OfBetaManagedAgentsModelConfigEffortBetaManagedAgentsEffortLevel` |
| `OfContainers` (beta unions) | `OfContainer` |

Constructors named after the first two fields are renamed in the same way. The remaining four have no constructor in v2. `MessageCreateParamsContainerUnion` is an exception to the last row, because it keeps `OfContainers`.

**Cause 2: the constructor was removed.** Go SDK v2 made required one-value `Type` fields constants, and four constructors whose only argument was the type no longer exist under any spelling: `BetaManagedAgentsEventParamsOfUserInterrupt`, `BetaManagedAgentsMultiagentRosterEntryParamsOfBetaManagedAgentsMultiagentSelfs`, `BetaManagedAgentsCredentialNetworkingParamsOfUnrestricted`, and `BetaOutputBehaviorParamOfCreateNew`. The fix is to assign a pointer to the empty struct to the union's field:

```go
anthropic.BetaManagedAgentsEventParamsUnion{
	OfUserInterrupt: &anthropic.BetaManagedAgentsUserInterruptEventParams{},
}
```

**Both causes together.** Code that called the `MultiagentSelfs` constructor must now set a union field, and that field is `OfBetaManagedAgentsMultiagentSelfs` or `OfBetaManagedAgentsMultiagentSelf` depending on the installed v2 release.